**Q: How do I tell whether Claude Tag is hooked up to PagerDuty in this Slack channel?**

Ask it directly in that channel:

```text
@Claude what can you access from this channel?
```

That message is how you check which connections Claude Tag has there. A connection is what lets Claude reach an outside tool. For watching monitors and alerts, the one to look for is Monitoring, which covers tools such as PagerDuty, Datadog and Sentry and is required for reading dashboards and alert state. If the channel is missing the connection you need, an admin can add it. Run this check in the channel that receives your alerts before setting up dashboard checks or alert investigations.